**Q: A spend limit object has `"amount": null`. Unlimited spending, then?**

Don't assume so. In the Claude API's beta organization endpoints, a spend limit (type `spend_limit`, with an ID of the form `spl_...`) is a cap on metered spend for one scope and one period. The scope is what the limit applies to, such as a single user. An `amount` of `null` means only that no numeric cap is configured at that scope. Check the effective report (`GET /spend_limits/effective`) to see whether a limit still applies.

A non-null `amount` is an integer string in the minor unit of `currency`, the ISO 4217 code of the organization's billing currency. With `"currency": "USD"`, "50000" is $500.00.